**So many tokens! Could someone map out which credential goes with which call when setting up Linked billing?**

**Answer:** Anthropic's sample code for Linked billing (beta on the Claude API) uses one credential per kind of call:

| Call | Credential |
| --- | --- |
| SDK and CLI | Your operator service account's federation settings in environment variables, with the federation JWT's file in `ANTHROPIC_IDENTITY_TOKEN_FILE` |
| cURL to the Claude API | The service account's access token in `ANTHROPIC_AUTH_TOKEN` |
| Requests to `auth.claude.com` | A client assertion, which is a JWT from your identity provider for the app's **Expected audience** |

The operator service account is the identity your back end sends requests as. All of the samples also need your app's client ID and redirect URI, found on the app's page in the Claude Console.